**Q:** Where's the installer for the Claude Science desktop app? I need to reinstall it so I can migrate my projects.

**A:** You can't download it anymore, and you don't need it. The standalone Claude Science app is no longer available to download, whether to reinstall it or to use it on another computer. Adding your app work to Claude requires neither the app nor access to it.

On the computer that holds your work, go to claude.ai/move-claude-science and follow the steps to choose the projects to add. If the app is still installed and open there, quit it first, because closing its window isn't enough. On Team and Enterprise, an admin may need to allow adding work, and organizations with HIPAA compliance enabled can't add work after March 31, 2027.